Two colleagues at a logistics firm run the same Python agent, in which a helper agent starts a further helper. On Samir's laptop the first helper carries on without waiting, and on Greta's it waits for the second.

Their Python Agent SDK versions are the thing to compare. The calls go through Claude Code's `Agent` tool, and the default for a call without `run_in_background` changed. Before Python SDK v0.2.169, agents started by subagents ran in the background by default, just as agents started by the main agent do. Version 0.2.169 was the first release to bundle Claude Code v2.1.302 or later.

From v0.2.169, a calling subagent waits for the new agent by default, unless that agent's definition sets `background` to `True`. If Samir's `claude-agent-sdk` is older than v0.2.169, moving to that version or later gives him the waiting default.